**Could someone paste a sensible starting `tools` block for a Claude Managed Agents coding agent that doesn't need to browse?**

This is the recommended starting point for the prebuilt toolset:

```json
{
  "tools": [
    {
      "type": "agent_toolset_20260401",
      "default_config": { "enabled": true, "permission_policy": { "type": "auto" } },
      "configs": [
        { "name": "web_fetch", "enabled": false },
        { "name": "web_search", "enabled": false }
      ]
    }
  ]
}
```

`default_config` enables the built-in tools and puts them under `auto`, the policy in which the server evaluates each call and runs it, denies it or pauses for approval. The two `configs` entries switch off `web_fetch` and `web_search`, leaving `bash`, `read`, `write`, `edit`, `glob` and `grep`. Both parts must be written explicitly, because a bare toolset enables all eight tools and defaults to `always_allow`.